An operations manager at a design studio pays for the Claude Team plan in a currency other than US dollars. The studio has grown, and he wants to move it to the Claude Enterprise plan while keeping the invoices in that same currency. Enterprise billing doesn't work that way. Claude Enterprise plans are billed in USD, and choosing a different purchase route changes nothing, because self-serve and sales-assisted Enterprise plans both bill in US dollars. His current currency also determines how he upgrades. An organization whose Team plan is billed in another currency should contact Anthropic's Sales team to make the move to Enterprise. His next steps are to get in touch with Sales about the upgrade and to tell the studio's accountant that Enterprise charges will arrive in USD.